**Thinking on Claude Haiku 5.5**

Thinking is the reasoning a Claude model does before it answers. On the Claude API, the two Haiku generations control it in different ways.

Claude Haiku 4.5 uses manual extended thinking: the developer sets `budget_tokens`, and no `effort` parameter exists. Claude Haiku 5.5 supports adaptive thinking alone and runs it unless told otherwise. It adds `effort`, which spans `low` to `max` with `medium` as the default. Thinking can be switched off with `thinking: {type: "disabled"}`, provided the effort is `high` or lower. Sending `budget_tokens` to Claude Haiku 5.5 produces a 400.

Whether the model thinks and whether you can read that thinking are separate questions. Claude Haiku 5.5 leaves thinking text out of its responses by default, so the absence of visible reasoning does not show that thinking was off. A developer who wants to see summaries sets `display: "summarized"`.

Multi-turn applications face one further rule, called preserved thinking. When an application sends earlier thinking blocks back to Claude Haiku 5.5 as part of the conversation, those replayed blocks are invalidated if earlier turns have been edited. Code written for Claude Haiku 4.5 that modifies history can break for this reason.

Adaptive thinking is also found on Claude Sonnet 4.6, a previous-generation Sonnet with a 1M context window and 128K max output tokens. The wording differs in an important way: on Claude Sonnet 4.6 adaptive thinking is supported and recommended, while on Claude Haiku 5.5 it is the only thinking mode offered.